Swap the API key, swap the base URL and swap the model name: those three edits were all it took to test Claude models from code already written for OpenAI, starting on February 27, 2025. Support extended to core chat completions functionality. The compatibility layer that made it work is the OpenAI-compatible endpoint that Anthropic added to the Claude API on that date.